**After `end_turn`, do I need filler text like "here's the update" to restart an async-tools conversation?**

No. On the Claude API, a `user` message holding only the late results (output for calls you first answered with `"status": "running"`) is enough:

```json
{
  "role": "user",
  "content": [
    { "type": "tool_result", "tool_use_id": "toolu_01", "content": "Job 12 finished: 228 passed." }
  ]
}
```

The exception is when Claude's turn-ending response was empty, meaning its `content` had no blocks. That case has its own handling. Claude's next response may call tools or end the turn again, so be ready for both. Although the message has the `user` role, don't count it as the user's approval of a risky call such as a deploy or a payment. Enforce approvals in your own code.